IT staff at Syracuse University were the group given a newly started pilot whose uptake Chief Digital Officer Jeff Rubin called immediate. Asked by Anthropic what was next for the university, he explained that the piloted tool was the thing the campus community asked for more than anything else, day after day. That most-requested product was Anthropic's Claude Code.